# Troubleshooting: a Claude Code mod's settings hook seems to do nothing

These entries cover `settings.read`, the mod hook that changes or refuses the settings Claude Code or a mod reads, and `classic.` hooks, which handle settings hook events from a mod.

**The `settings.read` hook runs when a mod calls `$.settings.read`, but never for Claude Code's own reads.**
Check the version, because this needs Claude Code v2.1.304 or later. From that version, expect a first run when Claude Code merges the session's settings after mods load, then further runs when settings or loaded plugins change.

**The `settings.read` hook is skipped on a work account or machine.**
With a Team or Enterprise login, or on a managed machine, the built-in guard can skip this hook in a mod you install or load with `--plugin-dir`. Look in the debug log. If it shows that the guard skipped your hook, ask your organization's administrator to install the mod as one of the organization's mods.

**A hook such as `classic.Stop` doesn't fire in the same environment.**
Adding the `classic.` prefix to a settings hook event's name is how a mod handles it. On Team or Enterprise logins and managed machines, the guard skips `classic.` hooks by default in a mod you install.

**The hook returns `{ value }`, yet the key stays the same in Claude Code.**
The replacement applies only if your new value fits the key's schema. In addition, a change to a key that Claude Code reads from each source separately, `env` for example, has no effect.

**Unrelated settings vanished.**
When Claude Code reads settings, a key left out of the returned `value` is unset, and a changed key has its whole value replaced. Start from the `value` that `next(e)` resolves to and modify a copy.